**Counting results in Linear**

Finding out how many issues match a filter in Linear means fetching the pages one after another and adding up the `nodes` in each. The reason, given in the Linear GraphQL API reference of the linear-api skill (claude-tag-plugins repository), is that Linear's paginated list fields, called connections, offer nothing beyond `edges`, `nodes` and `pageInfo`. A ready-made total appears only in the payloads of `searchIssues`, `searchProjects` and `searchDocuments`, where the field is named `totalCount`.

```graphql
issues(first: 250, after: "cursor") {
  nodes { id }
  pageInfo { hasNextPage endCursor }
}
```